In the partner-built Zoom plugin for Claude, `zoom-video-sdk-macos` is the skill for the Zoom Video SDK on macOS. The frontmatter at the top of its SKILL.md file marks it as not user-invocable and lists five trigger phrases:

```yaml
user-invocable: false
triggers:
  - "video sdk macos"
  - "zoom video mac"
  - "macos custom video"
  - "mac desktop video sdk"
  - "video sdk cocoa"
```

Four of these phrases mention macOS or Mac, and the last one mentions Cocoa.